The policy diff in the privacy-legal policy-monitor skill's direct query mode (anthropics/claude-for-legal) compares a proposed practice with the current privacy policy on six checks: data categories, purposes, third parties / subprocessors, retention, user rights, and disclosure / notice. Each row of the comparison table shows what the policy says, what the practice involves, and a verdict. The verdict is Covered (green), Gap (yellow) or Conflict (red).